Setting rubric weights goes faster with a concrete either-or choice than with abstract discussion. An owner might be asked to pick between someone with five years of commercial rooftop work but no supervisory experience and someone with two years plus three years leading a crew. Because the owner makes that trade-off whether or not it is spoken, Claude is directed to bring it into the open. The technique is part of the hiring-screener skill in the Small Business plugin by Anthropic.